Attorney-client privilege protects confidential lawyer-client communications on legal advice, and the work-product doctrine protects material prepared by a lawyer in anticipation of litigation. In Anthropic's view on using Claude for legal work, given as of June 2026 and not as legal advice, neither is waived by disclosure to a non-adversary vendor bound to confidentiality. Lawyers use e-discovery platforms, document-review vendors, court reporters, and translators on the same footing today.